# Decision guide: generated certificates or your own PKI for an MCP tunnel

An MCP tunnel on Claude Platform (research preview) involves two certificates: a CA certificate registered with the tunnel, and a server certificate that the MCP tunnel proxy presents during inner TLS. You can let the setup component create both, or issue them from your own public key infrastructure (PKI).

**Choose the setup component if you have no need to issue the certificates yourself.** Its output is compliant automatically. It produces an ECDSA P-256 CA that is valid for 5 years, plus an RSA 4096-bit server certificate that has a wildcard Subject Alternative Name (SAN) and lasts 90 days. On this route, there is no requirements list to check by hand.

**Choose your own PKI only if it can answer yes to these questions.**

1. *Can the registered CA sign the server certificate directly?* Intermediates between the two are not allowed. The server certificate must also carry an `AuthorityKeyIdentifier` equal to that CA's `SubjectKeyIdentifier`.
2. *Does the CA have the right extensions?* It needs `BasicConstraints` with `CA:TRUE`, marked critical, along with a `SubjectKeyIdentifier` and a `KeyUsage` that includes `keyCertSign`.
3. *Does the CA fit the upload format?* One PEM-encoded certificate is accepted, with a maximum size of 8 kB.
4. *Is the server profile's extended usage compatible?* A server certificate may leave out `ExtendedKeyUsage`, but when the extension is there, `serverAuth` must be among its values.
5. *Are keys and signatures strong enough?* Both certificates need RSA of at least 2048 bits or ECDSA of P-256 or larger, a SHA-256 or stronger signature, and validity dates that include the present.
6. *Does the SAN cover the routes?* It must include a DNS name matching `<route>.<tunnel-domain>`.